**My integration test asserts that the `code_execution` result shows up right after the first batch of tool results. It fails intermittently under programmatic tool calling. Bad assumption?**

Yes. In programmatic tool calling on the Claude API, code inside the `code_execution` tool calls your client tools and pauses until you return `tool_result` blocks. Sending them resumes the code, but the `code_execution` block's own result is delivered only when that code completes. Completion can take more than one round of tool results, so the first reply isn't guaranteed to be the last. Rewrite the test to keep answering each new `tool_use` block, passing back the `id` from the response's `container` field, and assert on the result block once it arrives.